**Fetching a project document from the shell**

Pulling a project document from a terminal takes a URL on `api.anthropic.com` that ends in the document ID, plus a version header and an authorization header. With the shell variables `DOCUMENT_ID` and `ANTHROPIC_COMPLIANCE_API_KEY` set, the command looks like this:

```bash
curl https://api.anthropic.com/v1/compliance/apps/projects/documents/$DOCUMENT_ID \
    -H 'anthropic-version: 2026-10-21' \
    -H "Authorization: Bearer $ANTHROPIC_COMPLIANCE_API_KEY"
```

This command calls the Claude API's Compliance API endpoint named Get project document content.